**Q: Subagents in Claude Code aren't free, right? There's some cost to each one?**

Correct, they carry overhead. A subagent is an isolated Claude instance that takes a task and returns only the result to the main conversation. Anthropic's April 7, 2026 subagents guide lists three costs: each subagent spins up its own context, consumes tokens, and adds a layer of indirection between the developer and the work. Anthropic says the cost is justified when context isolation, parallelism, or a fresh perspective actually helps with the task. For smaller or tightly sequential tasks, the guide says that sticking to the main Claude Code conversation is usually the simpler choice.